**`cache_control` on a `search_result` block**

Setting `cache_control` on a Claude API `search_result` block (citable text with a source and title) caches that block through prompt caching so that later requests can reuse it. Repeated requests then cost less and have lower latency. The field goes on the search result block itself, at the same level as `citations`. Prompt caching's own requirements, including minimum cacheable lengths, still apply.

```json
{
  "type": "search_result",
  "source": "https://docs.company.com/guide",
  "title": "User Guide",
  "content": [{ "type": "text", "text": "..." }],
  "citations": { "enabled": true },
  "cache_control": { "type": "ephemeral" }
}
```